**Q: Our lab is replicating an experiment that used Claude Opus 4.1. Swapping models would change the study. Is there any way to still reach it?**

A: Not through an ordinary request. Claude Opus 4.1 (`claude-opus-4-1-20250805`) was retired on August 5, 2026, and all requests to it on the Claude API return an error. There is a route meant for your situation, though: researchers can request ongoing access through the External Researcher Access Program. It is a request, so apply before you plan runs around it. For work that doesn't depend on that exact model, the upgrade recommended at retirement was Claude Opus 5.